Avoiding conflicts when several Claude Code sessions work on one repository is the reason DoorDash co-founder and CTO Andy Fang gave for using a git worktree, a separate working directory for the same repository. It is part of a setup in which he works across multiple repositories and aims to have a couple of sessions running at once. Fang described this to Claude Code creator Boris Cherny in Anthropic's Office Hours series.